One job per notification was the original design for a ferry operator's timetable agent. The developer now wants each wake-up to empty the whole backlog and is unsure which call does that in Python.

For a webhook-triggered self-hosted worker in Claude Managed Agents (beta), the `session.status_run_started` event is the signal to start polling the environment's work queue. Anthropic's sample handler drains that queue by looping over the SDK's poller with `async for`:

```python
async for work in client.beta.environments.work.poller(
    environment_id=environment_id,
    environment_key=environment_key,
    block_ms=None,
    reclaim_older_than_ms=2000,
    drain=True,
    auto_stop=False,
):
    ...
```

Besides the environment ID and key, the sample sets four options: `block_ms=None`, `reclaim_older_than_ms=2000`, `drain=True` and `auto_stop=False`. Inside the loop, each claimed item is handed to `handle_item()`, which downloads skills, runs tool calls and posts results back.